A retail chain's data team syncs Claude Enterprise records into a warehouse overnight. One client-side throttle paces every request made with the team's Compliance Access Key, on the assumption that one key means one request allowance. The team is now adding a step that lists plugins and their versions.

That assumption doesn't hold for the new step. Plugins and plugin marketplaces are read through the Plugins API, which is part of the Admin API. A Compliance Access Key with `read:compliance_org_data` may call its read endpoints while the Compliance API is on, but those calls are counted against the Admin API's rate limits. They don't draw on the Compliance API's rate limits, even though the key is a compliance key.

The team should pace plugin reads according to the Admin API's limits and track them separately from the calls that the job makes to Compliance API endpoints.